The same C# language-practice app ships in two editions: one calls the Claude API directly, and the other uses `AnthropicFoundryClient` from the `Anthropic.Foundry` package. Its maintainer wants declined requests handed to another model in both and hopes one mechanism will do.

The platform decides which refusal fallback mechanism applies. The beta server-side `Fallbacks` parameter, whether in its `"default"` form or its array form, is documented only for the Claude API and Claude Models on Google Cloud (Anthropic managed). The direct edition can therefore send it along with `Betas = ["server-side-fallback-2026-07-01"]`.

The Foundry edition instead sets `Handlers` on its own platform client. The pattern, shown on `AnthropicClient`:

```csharp
new AnthropicClient { Handlers = [new BetaRefusalFallbackHandler { Fallbacks = [new("claude-opus-4-8")] }] }
```

One exception applies: if the app sends `claude-sonnet-5-5` requests with `between_tools`, those requests can't use the handler.